"Where do we actually start?" asks the head of research at a medical research institute, who has a small budget for AI and no shortlist. Anthropic's "Enterprise AI Transformation Guide for Life Sciences" names three strong first projects for a pilot, meaning a limited initial trial:

1. Scientific documentation and regulatory report generation, which accelerates existing workflows without altering scientific judgment.
2. Research synthesis and literature review, where the work stays assistive and fully reviewable.
3. Clinical trial protocol analysis, where a human validates every finding.

The guide offers these because life sciences demands a measured approach. In its view, lower-risk, high-value applications build capability and trust before an organization tackles more complex scientific decision support.